**How "What day is 103 days from today?" gets answered with tools**

Answering "What day is 103 days from today?" takes two pieces of work in a fixed order: learning today's date, then adding 103 days to it. In the multi-turn example from Claude Academy's course on Claude with Google Cloud's Vertex AI, each step is a separate tool request that the application's server executes and reports back on. Claude gives the final date after both results have arrived. The first step is handled by the tool `get_current_datetime`, requested through a tool use block, and the second by `add_duration_to_datetime`.